Coding agents like Claude Code, running in the terminal or on the desktop, are the intended users of an Atlassian tool that gives them an interface to a person's entire work context. Atlassian calls the interface "agent-first" and says it was purpose-built for such agents. The tool is Teamwork Graph CLI, and the Claude marketplace offers it as the plugin `atlassian-twg-cli`.